**What goes in the result I send back after a computer use action?**

Experienced with ordinary tool use on the Claude API. Is a reply for `computer_toolset_20260801` just the ID plus content, or is there something extra?

**Answer:** Include `toolset_name` as well. Every `tool_result` for a member of the computer toolset (`screenshot`, `left_click`, `type` and the rest) carries `"toolset_name": "computer"`, on error results as well as successful ones. In Python, where `block` is the `tool_use` block you are answering:

```python
result = {
    "type": "tool_result",
    "tool_use_id": block.id,
    "toolset_name": "computer",
    "content": "typed: hello",
}
```

The `content` field takes either a string, as shown here, or a list of content blocks, which is how you return a screenshot image. A failed action adds `"is_error": True` to the same shape.